**A name, type, or size that doesn't match the file (Inference hooks)**

An upload called `notes.txt` need not be text, and its reported type and size can be wrong too. The caller can set the name and sway the other two, and Anthropic can clean or shorten the name along the way. The bytes themselves pass through unchecked and might be broken or built to attack a parser. In Inference hooks, the Claude Enterprise feature with beta file checks, these untrusted parts of a file frame are `file_name`, `media_type`, `size_bytes`, and `content.data`.